**Q: Our Claude Agent SDK app has a stop button that interrupts the query. If someone clicks it while a `PreToolUse` hook is still deciding, can the tool run anyway?**

On Claude Code v2.1.208 or later, it can't. Interrupting the query while a hook callback is pending makes Claude Code cancel the pending tool call. Older versions behaved differently: before v2.1.208, the tool call could still proceed if the interrupt arrived during a pending `PreToolUse` callback, the hook that runs before a tool call. If your stop button must keep that tool from running, confirm that the app uses v2.1.208 or later.